**I ran the road trip planner back when it was in the cookbooks. To clean up after the claude-quickstarts version I still use `npm run teardown`, don't I?**

Not anymore. Both `npm run setup` and `npm run teardown` are gone from the version of the road trip planner in anthropics/claude-quickstarts. Teardown is now a shell script in the `agents/` directory:

```
./agents/teardown.sh
```

Its counterpart is `./agents/setup.sh`, which, together with the `ant` CLI, creates the two agents, the environment and the vault from YAML definitions under `agents/`. The change arrived when this Claude Managed Agents example moved out of anthropics/claude-cookbooks.